**Permission rules in Claude Code**

Permission rules are settings that tell Claude Code how to treat specific actions. A rule can pre-approve an action, deny it, or require your approval before it runs. The rules are not a complete list of what may happen in a session. When an action matches no rule, it can still run, and whether it does depends on other settings such as the permission mode, which is the session setting that controls how Claude Code approves tool calls.